# Note to a Primary Owner: What This Key Request Asks of You

You have been asked for a credential for the Plugins API, the interface for inventorying and managing your organization's Claude plugins. The request reached you because the primary owner is the person who creates Enterprise Admin API keys.

**Confirm the API applies.** It is open to Claude Enterprise organizations only, so the organization must be on a Claude Enterprise plan. It is unavailable to Claude Platform (Claude Console) organizations and to organizations that have HIPAA readiness enabled.

**Ask which HTTP methods the tool will call.** The answer points to the scope, which is the permission attached to the key:

- A reporting script that sends `GET` requests fits `read:plugins`.
- A tool that sends `POST` or `DELETE` requests, such as a publisher, fits `write:plugins`.
- A tool that does both can be given both scopes.

The method is a guide with exceptions, because some endpoints accept other scopes. Marketplace validation, for example, uses `POST` yet is granted by `read:plugins`. Two scopes beyond this pair also allow reads.

**Create the key.** In claude.ai, go to **Organization settings**, then **API**, or open https://claude.ai/admin-settings/api-access directly.

**Know what you have issued.** The organization owns the key, not you personally, and it continues to work after its creator has left. It should not be shared or checked into source control. Anthropic's Plugins API examples read it from the `ANTHROPIC_API_KEY` environment variable, and a tool that follows this pattern keeps the key out of its code.